Slow completion of an unusually big, search-heavy Claude batch does not have to mean that something broke. The Message Batches API retries throttled requests by itself, so the work continues and the developer has no handling to add. The delay can come from a safeguard: highly concurrent processing could otherwise use up the organization's rate limit for web search. To prevent this, the batch worker applies a per-organization throttle to the `web_search` server tool.